**Our forward proxy wants a login. Can I put it in the URL for the MCP tunnel?**

*I'm deploying a Claude Enterprise MCP tunnel with Helm and was about to embed a username and password in the `HTTPS_PROXY` value.*

On Helm, don't. The address that you set in `HTTPS_PROXY` gets stored in the pod spec and in the Helm history, so any credentials inside it would be stored there as well. Keep the value free of them, like `http://proxy.example.corp:3128`.

When a forward proxy demands credentials, the preferred approach is a rule that allows the tunnel stack through without any. That preference holds for Docker Compose installs as well as Helm.